Chamelio's connector for Claude, available on the Claude marketplace, includes tracking of legal tasks. Through it, Claude can report which tasks are in progress in Chamelio, the step that each of those tasks is waiting on, and the people involved. Chamelio is a platform built for in-house legal teams.